Can requests be intercepted in the Anthropic SDK when Claude is accessed through a cloud provider? On AWS, the capability is stable for Amazon Bedrock, including bedrock-runtime, and for Claude Platform on AWS. With Claude Models on Google Cloud, it is stable whether the offering is Anthropic managed or Google managed. Microsoft Foundry and the Claude API have it as stable too. The capability is SDK middleware, the hook that runs code before a request is sent and after its response is received.